**What do I actually gain and lose if I stop Claude from reasoning before it answers?**

On Claude Platform this is called turning off thinking. Thinking is the reasoning step that Claude does before it replies, and with it turned off, Claude answers the request with no reasoning first. The gain is speed and cost: short, routine tasks, such as labeling a support ticket as billing, bug or feature request, take less time and use fewer tokens. The loss is quality on tasks that have several steps. Judge the trade by the shape of your workload: a one-label classification is the kind of job that benefits, and multi-step work is the kind that suffers. The option exists on the Messages API, and only on models that allow it, including Claude Sonnet 5.5 and Claude Haiku 5.5.